The tunnel client starts the request path of a Claude Enterprise MCP tunnel by connecting out from the customer's network to Anthropic and staying connected. When a member uses the connector, Claude's encrypted request arrives at the tunnel client and passes, still encrypted, to the proxy. The proxy decrypts it, finds the matching route and forwards it to the Model Context Protocol (MCP) server. The response travels back through the proxy and the tunnel client to Claude.